# Troubleshooting: the wrong copy of an MCP App widget is active in Claude

These entries concern MCP App widgets that Claude renders more than once in a conversation, and the supersession pattern, in which copies compare an ordering key over `BroadcastChannel` so that older ones switch themselves off.

**Several copies of the widget respond at once.**
This is the default. Claude mounts a new iframe for each call to a tool that renders an MCP App, and no host API exists to unmount the earlier ones. The copies have to disable themselves through supersession.

**An old copy still sends messages or updates model context.**
Each live copy sends these independently of the others. Model-context updates are data exposed for Claude to read through a tool call rather than with the user's message. Greying out the UI is only part of being superseded. On seeing a younger sibling on the channel, a widget should also disable its buttons and short-circuit every call that mutates model context or injects messages.

**An older copy wins after a stored conversation is reopened.**
Check whether the ordering key is a client timestamp. On reopening, Claude lazy-mounts widget cells as they scroll into view, so an older widget can mount later than a newer one and would rank as newest. Mount time says nothing reliable about tool-call order. Mint the key on the server and return it in the tool result's `structuredContent`.

**An older copy becomes active again after scrolling back.**
This is a limit of the pattern. Only loaded copies take part in the election, and Claude can unload a copy that is far out of view. An older copy can therefore be active again when the user returns to it.